Suppose a platform team wants an MCP tunnel (a Claude Platform research preview feature) on its Kubernetes cluster but has no wish to create a Workload Identity Federation rule. Anthropic's Helm chart supports that choice, with a trade-off: nothing in the chart contacts an API, so the setup component is skipped and the CronJob that renews the server certificate is absent. The team supplies the tunnel token and certificates as Secrets instead. This mode, installation without programmatic access, is turned on in `values.yaml` with `setup.enabled: false`.